Checkout errors start climbing at an online grocer late on a Friday. The on-call engineer has an error report, several services that could be at fault, and no clear lead.

Anthropic's article on the key benefits of agentic coding describes how an agentic system like Claude Code handles a production issue of this kind. It analyzes the error report, searches relevant log files, traces the issue across multiple services, and identifies the root cause, which in the article's example sits in a shared library. It then generates a fix that doesn't break dependent systems, creates comprehensive test coverage for the edge case, and prepares a pull request with detailed documentation. If the first hypothesis proves wrong, the article says, the system pivots to alternative explanations rather than stopping.